**Reading flagged prompts and responses on Google Cloud**

The content of flagged messages, meaning their prompts and responses, is read through the Safety Cases API on Claude Models on Google Cloud (Anthropic managed). The request is `GET /v1/compliance/review/items/{id}`. Among the predefined IAM roles, access is limited to Claude Admin (`roles/claude.admin`), and callers without the permission get HTTP 403 from Google Cloud. The permission that the route checks is `complianceReviewItems.get`.